**Where does an MCP tool's output end up?**

*First week with the Anthropic Go SDK. My MCP connector request succeeds, but I'd like to see what the MCP tool itself returned, and count the failures for a metric. Is that visible to me at all?*

Yes, it is in `response.Content`. The Claude API's MCP connector (beta) returns a tool's result as an `anthropic.BetaMCPToolResultBlock`. Its `IsError` field flags an error, which suits your metric, and `b.JSON.Content.Raw()` gives you the raw content.

```go
failures := 0
for _, block := range response.Content {
    switch b := block.AsAny().(type) {
    case anthropic.BetaMCPToolResultBlock:
        if b.IsError {
            failures++
        }
        fmt.Println("result:", b.JSON.Content.Raw())
    }
}
```

Here `response` comes from `client.Beta.Messages.New` with `anthropic.AnthropicBetaMCPClient2025_11_20` in `Betas`. The matching call appears as an `anthropic.BetaMCPToolUseBlock`.